Not every deletion in the Zoom Contact Center Asset Library uses the delete scope. Removing a whole asset or an asset category requires `contact_center:delete:asset_library:admin`, but one endpoint is listed under the write scope, `contact_center:write:asset_library:admin`, in the granular OAuth scopes file of the Zoom plugin at `partner-built/zoom-plugin` in anthropics/knowledge-work-plugins. The exception is the endpoint named "Delete asset items".